**What does the `thinking-binding-controls-2026-08-01` header get me?**

*Found it in a colleague's client config with no comment. Worth keeping?*

Keep it if thinking blocks might travel between accounts. Blocks produced by Claude Fable 5.2 or Claude Mythos 5.2 are account-bound: they work only in the producing account or one linked to it. When a different account sends one, the API drops it before the model receives it, and the request succeeds.

This beta header makes those drops visible. With it set, the response lists every dropped block in `input_transformations`, marked with:

```text
reason: "organization_binding_mismatch"
```

The reporting is a beta feature, and it applies on the Claude API and on Claude Models on Google Cloud (Google managed).